**Q: I'm using Anthropic's launch-your-agent skill and I want my agent to post to Slack, but I don't have the Slack credential with me today. Does the skill cover that?**

It does. launch-your-agent, a Claude Code skill in the GitHub repository anthropics/launch-your-agent and a reference implementation for building on Claude Managed Agents, includes a mock-connectors reference for this situation. The reference applies when a founder wants a connector such as Slack, email, an issue tracker, their own backend or a brokerage, and it can't be wired in the current session. Three reasons are named: the credential isn't on hand, OAuth is too slow, or the founder simply wants to keep moving. A missing Slack credential is the first of these, and the skill's answer is to mock the connector visibly.